**What do values like type, access type and enforcement status actually look like on a Claude API user profile?**

The sample response of the Get User Profile endpoint (`GET /v1/user_profiles/{user_profile_id}`, in the beta part of the Claude API reference) shows them as follows, with the other fields trimmed:

```json
{
  "access_type": "application",
  "created_at": "2026-03-15T10:00:00Z",
  "enforcement_actions": [],
  "enforcement_status": "unrestricted",
  "type": "user_profile",
  "updated_at": "2026-03-15T10:00:00Z"
}
```

So `type` reads `"user_profile"`, `access_type` reads `"application"` and `enforcement_status` reads `"unrestricted"`. The `enforcement_actions` field is an array with nothing in it, while `created_at` and `updated_at` are timestamp strings. These are the values of one sample profile, so don't read them as a complete list of possible values.